An administrator may put `permissions.defaultMode` or `apiKeyHelper` in a lower-ranked managed source and find that Claude Code ignores it, even though the selected source leaves it unset. The same happens with keys such as `policyHelper`, `modelPicker`, `parentSettingsBehavior`, `proxyAuthHelper`, `otelHeadersHelper`, `gcpAuthRefresh`, `awsCredentialExport`, `awsAuthRefresh` and `customHeadersHelper`, the last having an exception for a command placed in the same source as `forceLoginGatewayUrl`. Such keys come solely from the source that `"first-wins"` would choose, even when `managedSourcesBehavior` is `"merge"` (v2.1.242 or later) and other keys are combined across sources.